**What I know is a single project appears under a `claude_proj_` ID and also under a `chan_` ID. What happened?**

That project was upgraded. After an upgrade, reports from the Usage and Cost Analytics API (beta, header `analytics-usage-cost-2026-08-24`) can list one project under two separate IDs, one beginning with `claude_proj_` and the other beginning with `chan_`. Seeing both is expected.

It's one of three reasons a project occupies more than one row, and the only one where the IDs differ. In the other two, the ID stays the same: either the request splits rows by time period or another dimension, or the project's tag value was set, changed, or removed during the range.